A front-end developer wants to try the live exercise from Anthropic's "Picking the Right Model" workshop but has never built a test suite for language models.

Option B covers her case by using Sierra's tau2-bench, airline domain, as a stand-in eval. To install it, she opens Claude Code in the workshop folder and pastes:

> Read TAU_BENCH_SETUP.md and follow the instructions in the file.

She waits until the smoke test passes. Then she runs `cd tau2-bench`, opens Claude Code in that directory and pastes the second prompt:

> Use the eval-audit-and-sweep skill. Skip the audit for now and do a sweep for this eval (taubench airline).

The `eval-audit-and-sweep` skill is the workshop's Claude Code skill, and a sweep runs the eval across models, extended thinking and effort settings to compare them.